**`options.env` for OpenTelemetry in TypeScript**

`options.env` carries telemetry variables into a `query` call in the TypeScript Claude Agent SDK, imported from `@anthropic-ai/claude-agent-sdk`. Since `env` replaces the inherited environment in TypeScript, `process.env` is spread first and the `otelEnv` object second. The enhanced telemetry flag is there for traces, which are in beta.

```typescript
import { query } from "@anthropic-ai/claude-agent-sdk";

const otelEnv = {
  CLAUDE_CODE_ENABLE_TELEMETRY: "1",
  CLAUDE_CODE_ENHANCED_TELEMETRY_BETA: "1",
  OTEL_TRACES_EXPORTER: "otlp",
  OTEL_METRICS_EXPORTER: "otlp",
  OTEL_LOGS_EXPORTER: "otlp",
  OTEL_EXPORTER_OTLP_PROTOCOL: "http/protobuf",
  OTEL_EXPORTER_OTLP_ENDPOINT: "https://collector.example.com:4318",
  OTEL_EXPORTER_OTLP_HEADERS: "Authorization=Bearer your-token",
};

for await (const message of query({
  prompt: "List the files in this directory",
  options: { env: { ...process.env, ...otelEnv } },
})) {
  console.log(message);
}
```